A real-estate listing tool used to get a daily series from the legacy Usage and Cost API without asking for one. After the developer switches to the newer endpoints, each model comes back as one total for the whole week.

A default disappeared. The legacy parameter `bucket_width` defaulted to `1d`. In the Usage and Cost Analytics API (in beta) it is named `time_bucket_width` and has no default. Omitting it yields whole-range totals, and passing `time_bucket_width=1d` restores daily rows. Setting it makes `ending_at` required.

The cost endpoint is also more flexible now: it accepts every filter, plus `1m` and `1h` buckets. Hourly cost for one day, in the Python SDK:

```python
client = anthropic.Anthropic()

rows = client.beta.organization.analytics.cost.list(
    starting_at="2026-09-01T00:00:00Z",
    ending_at="2026-09-02T00:00:00Z",
    time_bucket_width="1h",
    group_by=["model"],
)
```